**New and Experienced Developers Compared: Claude at Palo Alto Networks**

The Claude Platform case study of Palo Alto Networks, a cybersecurity company that uses Claude on Google Cloud, separates the benefits for developers who are new from the benefits for those who are experienced.

| | New developers | Experienced developers |
|---|---|---|
| Main benefit | Onboarding time drops from months to weeks. | Claude acts as an always-available pair programmer. |
| Kind of help | They understand complex codebases without extensive senior developer support. | They get assistance with complex debugging and architectural decisions. |
| Effect on code | They contribute to production code faster. | They receive instant feedback on code quality and performance optimization. |

The newcomer column has a measured result behind it. In the company's pilot program, junior developers were given integration tasks on a complex product of which they had no prior knowledge, and with Claude's assistance they finished those tasks 70% faster.

A second comparison concerns the models, which Palo Alto Networks divided by task at the time of the case study. Real-time code completion went to Claude 3.5 Haiku. Complex tasks, including architectural explanation and complex code generation, went to Claude 3.5 Sonnet, which developers used through code chat in the IDE (integrated development environment). The case study argues that the location of these tools matters: when development, explanation and debugging are all integrated into the IDE, developers stay in their flow state more easily and switch context less.